**Pull request creation in automated debugging**

Pull request creation is the final step of the automated debugging workflow with Claude, which runs as a GitHub Action. The workflow commits the fixes Claude has made and automatically opens a pull request. A developer can then verify the changes before merging them. For this step to work, the workflow must have proper write permissions on the repository, since it needs them to create pull requests.